**Getting a specific font on a page Claude Code publishes**

If you want a certain font, state its name in the prompt or list it in the design system recorded in your project. How it reaches the page depends on its origin: Claude can load it from Google Fonts, and a typeface from anywhere else is embedded as a `@font-face` data URI. A font that doesn't load won't stop rendering, because each one has a fallback stack. This is how typography works in Claude Code artifacts, interactive claude.ai pages offered on Pro, Max, Ultra, Team, and Enterprise plans.